Free access to FDA guidance, warning letters, drug labels, device approvals and scientific literature, with original-source citations, is offered through a plugin in the Claude marketplace. That plugin is Arca FDA, Trials & PubMed, and its page is claude.com/marketplace/plugins/arca-life-sciences. The listing presents the whole offering as biomedical research and regulatory intelligence at no cost to the user.